An HR onboarding bot provisions a new hire's accounts with a slow custom tool. Provisioning must happen only once, so the developer removes the tool from the list as soon as the job is over. The very next request comes back with a 400 error.

The provisioning call was made through async tools on the Claude API: the application answered with a running result (`"status": "running"`) and later delivered the outcome as a late result. After a tool has been called this way, its definition has to be present in every later request of that conversation. The call having ended makes no difference, and leaving the definition out produces the 400.

Restoring the definition in `tools` fixes the error. To keep Claude from calling the tool again, the supported route is mid-conversation tool changes. The wait tool's entry is also required whenever `messages` contain a running or late result.